**What `sandbox.filesystem.denyWrite` does**

`sandbox.filesystem.denyWrite` is the Claude Code setting that blocks sandboxed commands from writing to specific paths, even paths inside a directory that is otherwise writable. Its value is an array of path strings that use the sandbox path prefixes: `/` for absolute paths, `~/` for the home directory, and `./` or no prefix for relative paths. It can go in any settings file and is unset by default. Claude Code merges its entries across every settings scope the session loads.